**Spell checking while typing prompts in Claude Code**

*New here, and my typing is awful. Does Claude Code have any kind of spell check in the prompt box?*

Yes, as an option. Version 2.1.235 of Claude Code, from August 18, 2026, added a `spellcheck` setting that underlines misspelled words in the prompt input while you type. It relies on a spell checker already on your machine: `aspell`, `hunspell` or `ispell`. One of those three needs to be installed for the underlining to work, since Claude Code uses your installed tool. The setting is optional, so you enable it if you want it.